# Worked example: reading a child organization's installation defaults

Suppose an administrator wants the default installation setting of each plugin marketplace that a child organization owns. The administrator uses the `anthropic_beta_plugin_marketplaces` data source from the Anthropic Terraform provider and holds a `read:org_audit` key created for all of the parent organization's linked organizations. A `read:compliance_org_data` key created the same way would also work. Such a key can read a child of its parent instead of the organization it was created in.

```hcl
data "anthropic_beta_plugin_marketplaces" "child" {
  organization_id = "<child organization UUID or org_-prefixed ID>"
  owner_type      = "organization"
}
```

The placeholder has to be replaced with the child's UUID or its `org_`-prefixed ID, because anything else returns a 400. A well-formed value returns a 404 when the organization is not a child of the key's parent, or when the Plugins API is not available there.

With a different key the rules change. Any other key may pass only its own organization's ID and receives a 404 for another organization. A key that has no organization of its own must pass `organization_id` every time.

Once the read succeeds, the administrator looks at `default_installation_preference` on each entry of `items`. If an entry shows `auto_install`, every Plugin in that marketplace without its own setting gets `auto_install` across the organization. The other named values are `required`, `available` and `not_available`, and a value that the API does not yet name is returned as stored. The attribute would be null for a member's personal plugin marketplace, a kind selected with `owner_type = "user"`.